Reviewing a pull request for a library-catalog assistant, an engineer sees a Helm settings file that pins an old sandbox API version and names an image tag from two releases ago. The team is midway through migrating its self-hosted Claude Managed Agents sandboxes on Google Kubernetes Engine (GKE) and hasn't yet upgraded the sandbox chart.

Both lines need attention now. In the move from the Agent Sandbox add-on's `v1alpha1` API to `v1beta1`, each environment's sandbox values file, `cma-values.yaml`, is edited after GKE serves both APIs and before that environment is switched:

1. Remove `gke.sandboxAPIVersion` if it was set.
2. Check that any `image.tag` or `image.references` matches the server's release.

The server must already run the latest release, with that release's images pushed. If the team has several environments, every one of their values files gets the same review.